**Q: What turns an ordinary async method into an MCP tool in Rust?**

The `#[tool]` attribute does. In `rmcp`, the Rust SDK for the Model Context Protocol, you place it on an async method and give it a `description` and an `output_schema`. The function `schema_for_output::<T>()` builds the JSON Schema that the tool advertises for its results, where `T` is your output type. The weather server example marks its alerts method this way:

```rust
#[tool(
    description = "Get weather alerts for a US state.",
    output_schema = schema_for_output::<Vec<Alert>>()
)]
```

Its forecast method uses the description "Get weather forecast for a location." with `schema_for_output::<Forecast>()`. `Alert` and `Forecast` are structs that derive `JsonSchema`, and the top-level array shape of `Vec<Alert>` is first allowed in MCP revision 2026-07-28.